# Runbook: Loud and Quiet Failures When Claude Thinks and Uses Tools

Mistakes in a thinking tool loop on the Claude API fall into two groups: those that return an error and those that let the request through.

## Failures that raise an error

- **Altering a run of thinking blocks.** Editing blocks, changing their order, or removing only some of them returns a 400 error. Restore the assistant message exactly as Claude produced it.
- **Filtering out `redacted_thinking`.** Passing back `thinking` blocks alone leaves the turn incomplete and can return a 400 error. Both block types belong in the request, in their original order.
- **Forcing a call under extended thinking (deprecated).** `tool_choice` set to `any` or `tool` returns a 400 error.
- **Forcing a call on a model without forced tool use.** Such a model rejects it on every request, adaptive thinking included.

## Failures that can pass unnoticed

- **Removing all thinking blocks.** Claude resumes the same response after a tool result and relies on the reasoning that produced the call. That reasoning is lost even when the API reports no error.
- **Changing `thinking` between a call and its result.** No error is returned. The request is served with thinking off, blocks that would invalidate the turn can be stripped, and cached messages miss.
- **Forcing a call under adaptive thinking.** Where the model permits it, the request works, but the response starts with the call and has no thinking block.

## First check

Compare the assistant message in the outgoing request with the one Claude returned. When it is sent unchanged, Claude continues from its reasoning.